Issuing a second link to Anthropic's Verification Portal for the same user profile leaves the first one working until its own expiry. Say an end customer clicks your button twice: your platform makes two calls, gets two separate links, and either can be opened repeatedly while it's still valid. After expiry, a new call is the way to get a working one. These rules describe the user profile enrollment link in the Claude API.